A Canadian organization's AI policy draft is to be built from the TBS Directive on Automated Decision-Making, OPC AI guidance and Law Society of Ontario/BC/Alberta AI guidance. In Singapore the material is MinLaw guidance and the PDPC Model AI Governance Framework, plus MAS AI fairness principles for financial services. Australian drafts rely on the Australian AI Ethics Framework, OAIC AI guidance, state law society guidance and the Law Council of Australia AI guidelines. These jurisdiction lists appear in policy-starter, a skill of the ai-governance-legal plugin in Anthropic's claude-for-legal repository.